A game-community moderation service has a customer that sees `review-cases/` and `review-responses/` in the permissions for its own Amazon S3 bucket and wants to know which of them Anthropic's review role may change. For Enterprise Frontier Safeguards (EFS) on Claude Platform, the Terraform setup file treats the two prefixes differently in the policy `anthropic-efs-review-<bucket_name>`.

Writing is allowed under `review-cases/*`: `ReviewWritesCasesNamingTheKey` grants `s3:PutObject` when the request asks for SSE-KMS (`aws:kms`) and names the bucket's key by its ARN. That statement has no `If-None-Match` condition. Reading spans both prefixes, with `ReviewReadsCasesAndResponses` granting `s3:GetObject` and `ReviewListsCasesAndResponses` granting `s3:ListBucket` on `review-cases/*` and `review-responses/*`. All three statements exclude the source identity `anthropic-efs-review-removal`.

Nothing in the policy allows a write or a delete under `review-responses/*`, so that prefix is read-and-list only for this role.